The `page` parameter is the opaque pagination token used by the directory, project, and session endpoints of the Claude Platform Compliance API, in place of `after_id` and `before_id`. Those endpoints cover organizations, users, roles, role permissions, groups, group members, projects, project attachments, local and remote sessions, and session messages. Fill `page` with the `next_page` value from the previous response, unchanged. A malformed token returns a 400 `invalid_request_error` whose message is specific to the endpoint.